The Title VII disparate treatment template in the claim-chart skill of Anthropic's claude-for-legal repository takes its baseline from *McDonnell Douglas Corp. v. Green*, 411 U.S. 792 (1973). It lists four prima facie elements: membership in a protected class, qualification for the position, an adverse employment action, and circumstances giving rise to an inference of discrimination. The fourth often means that similarly situated employees outside the protected class were treated more favorably, or that someone outside the class filled the position. The jurisdiction's pattern instruction or governing statute controls over this baseline.